`aws bedrock create-foundation-model-agreement` is the AWS command that accepts a model's offer on Amazon Bedrock. In the setup for the Claude Security plugin's GitHub Action, an AWS admin submits Anthropic's use case form and accepts each model's offer with this command. The IAM role that the scan job assumes cannot do this. When the model is Fable, the admin must first set the data retention mode that AWS's model card names.